A sales rep enrolled six contacts in a sequence, and it looks as if two didn't go through. His instinct is to run the whole thing again.

The compose-outreach skill in the Common Room plugin warns against that. A repeat starts a new run and can enroll contacts twice, so the skill tells Claude not to retry automatically.

After enrollment, Claude reads commonroom_list_action_logs with the runId and reports each contact's outcome as succeeded, failed (with the reason) or pending. The rep can then see which contacts failed and why, and which are still pending.

For the failures, Claude offers to rerun only the failed contacts, and it does so only after the seller agrees. Contacts that already succeeded stay out of that rerun.